**Grouping agent work by agent in a trace**

Mireille runs four Managed Agents for a travel agency, and her tracing dashboard shows all their work in one undifferentiated pile. She wants one chart per agent.

The OpenTelemetry span to group on is `anthropic.session.turn`, which the Claude API emits for Managed Agents sessions. A turn is the work an agent does on a session thread for one trigger, such as a message. Its `gen_ai.operation.name` is `invoke_agent`, and four string attributes describe the agent that runs the turn's thread:

* `gen_ai.agent.id`: the agent's ID
* `gen_ai.agent.name`: its name
* `gen_ai.agent.description`: its description
* `gen_ai.request.model`: its model

Mireille can group by `gen_ai.agent.id`. Her queries must allow for gaps: `gen_ai.agent.description` is absent when the agent has no description, and both the ID and the description are absent on an advisor thread.